Folder paths and a user name are among the session details that Claude Desktop on 3P sends to its model provider, for example Google Cloud's Agent Platform, in each request that asks for a review of Claude's actions. The review lets a safety check examine what Claude does and block actions judged risky. Sessions ask for it when they run in Auto mode.